Recording `latest_version_id` before a Create a version call gives you a baseline in the Plugins API on Claude Platform. If the upload then fails with a `5xx`, loses its response, or returns an error that might follow your own retry, list the plugin's versions and examine only those newer than the recorded one. Without a recorded value, use time instead and examine the versions created since your first attempt. These are the candidates that your upload may have produced.